**Why would an SDK upgrade care about my own `httpx` imports?**

*I thought the HTTP library inside `anthropic` was an internal detail. A teammate still told me to grep for `httpx` before we go from 0.x to 1.x.*

Your teammate is right, because code can hand `httpx` objects to the SDK. In 1.x, the `anthropic` Python SDK replaced `httpx` with `httpx2`, its maintained, API-compatible fork with the same classes and behaviour. The swap matters where objects cross the boundary between your code and the SDK. These two searches find the candidate modules:

```bash
rg -n -F 'import httpx'
rg -n -F 'from httpx'
```

For each hit, check whether the module passes an `httpx` object to the SDK. Modules that use `httpx` only to call other services need no change.